Renée copied a short example request for fetching the next batch of resources and pasted it into her Model Context Protocol (MCP) client. It held a method name and a cursor, and little else. She attaches client details to her first request and assumes that follow-up requests can skip them, as the example seems to.

Such pagination examples leave out the `_meta` request metadata only for brevity. In MCP specification version 2026-07-28, every request MUST include the required `_meta` fields, and paginated list requests are no exception. The metadata omitted from those examples is:

- `io.modelcontextprotocol/protocolVersion`
- `io.modelcontextprotocol/clientInfo`
- `io.modelcontextprotocol/clientCapabilities`

Renée's first `resources/list` call needs the required `_meta` fields, and so does each later call that carries `params.cursor`, the opaque token copied from the previous response's `nextCursor`.